**Reporting a failed connection as an MCP log message**

To tell a client that a database connection failed, a Model Context Protocol (MCP) server can put the severity in `level`, name the origin in the optional `logger` field, and place the details in `data`. These three params go into a JSON-RPC notification whose method is `notifications/message`:

```json
{"jsonrpc": "2.0", "method": "notifications/message", "params": {"level": "error", "logger": "database", "data": {"error": "Connection failed", "details": {"host": "localhost", "port": 5432}}}}
```

This message format belongs to the Logging feature, which protocol version `2026-07-28` has deprecated.